**Q: We were planning to run the privilege and privacy reviews at the same time as IT sets up Claude access, not afterward. Does that match Anthropic's advice?**

Yes, that matches it. The adoption roadmap in Anthropic's guide "Claude for the legal industry" says to scope governance in parallel during the foundation phase, the first of three rollout phases: legal hold, privilege protection and data-privacy review should run alongside access setup. The same phase is when enterprise controls need to be configured. The roadmap names four of them: SSO (single sign-on), SCIM (a standard for provisioning user accounts), audit logs and custom data retention. All of this belongs to the stage before the pilot program launches.